To be complete, a DMCA counter-notice has to be signed by the subscriber, physically or electronically, and has to identify what was removed and the URL where it sat beforehand. It also needs a sworn statement, under penalty of perjury, of a good faith belief that mistake or misidentification caused the material to be removed or disabled. Last come the subscriber's name, address and telephone number, plus consent to federal district court jurisdiction and acceptance of service of process. Anthropic's ip-legal plugin (claude-for-legal repository) sets these out in its takedown skill as the four mandatory §512(g)(3) elements.